The labor line in the `quote-build` skill of Anthropic's Claude for Manufacturing plugin is, for each operation, setup hours plus run hours at the quoted quantity, multiplied by the labor rate. The hours come from a ranked ladder in `hours-ladder.md`, with one rung chosen per operation and never a single rule for the whole job. The rungs are a cited current-revision routing; else recorded closed-job actuals; else hours derived from the confirmed geometry estimate; else first principles, naming what would firm them up. The rung, path and cutting-data basis go on the internal sheet beside the line.